Sending tool results back to Claude Fable 5.1 is the moment to remind it to request independent tool calls together. The reminder reads: "First privately list what you need next; then request every item that doesn't depend on another's result in this one response." It is added each time results go back, directly after the user message that holds them. The vehicle is a turn-scoped system message, a `role: "system"` entry in `messages` with `clear_at: "next_user_message"`, which is in beta on the Claude API under the header `mid-conversation-system-clear-at-2026-08-21`.